**Add Workspace To Service Account (Claude API)**

"Add Workspace To Service Account" is one of the organization endpoints of the Claude API. It is a POST request whose path carries the ID of the service account:

```
POST /v1/organizations/service_accounts/{service_account_id}/workspaces
```

The caller has to authenticate with an OAuth access token that holds the `org:admin` scope. An Admin API key is not accepted by this endpoint, so it cannot stand in for that token.